**Q: Is there an "append" behavior for lists when overriding an agent per session in Claude Managed Agents? I'd rather send just the new tool than repeat everything.**

No append or merge exists. Any value you supply in an `agent_with_overrides` object replaces the agent's value in full for that session. A `tools` override that names a single new tool produces a session with that single tool and none of the agent's others.

Build the full set yourself. In this Python example, `existing_tools` is the list configured on the agent and `new_tool` is the addition:

```python
session = client.beta.sessions.create(
    agent={
        "type": "agent_with_overrides",
        "id": agent.id,
        "tools": existing_tools + [new_tool],
    },
    environment_id=environment_id,
)
```

If you want the agent's tools unchanged, omit `tools` and the session inherits them.